**Q: I put together a dashboard in Claude using the Sisense connector. It'll show up in Sisense for my colleagues, won't it?**

No. Dashboards in a Sisense MCP conversation are drafts that live in the chat, and they are never saved to Sisense. Within the conversation you have two starting points: open a dashboard that already exists in Sisense, or build one from charts you have made in the chat. Either way you can then filter it or add an AI summary. None of that work is written back, so your colleagues won't find the draft in Sisense.